Say a research team wants its own workspace on Claude Models on Google Cloud (Anthropic managed) instead of the Default Workspace. There are two ways to create one: in the Claude Console, or through the Anthropic Terraform provider in a separate configuration that holds the resource below. On this platform the resource acts on the whole organization, so it needs `roles/claude.admin`. The new workspace's ID is then what the team's own `platform = "google_cloud"` provider block sets as `workspace_id`.

```hcl
resource "anthropic_workspace" "research" {
  name = "research"
}
```